# Code review: model keys in Claude Code's `managed-settings.json`

**Context:** A Claude Enterprise organization already has a default model set in Organization settings > Models. This change adds a `managed-settings.json` file for Claude Code. Angle-bracketed values are placeholders, and neither model is the organization default.

```json
{
  "model": "<model-A>",
  "availableModels": ["<model-A>", "<model-B>"]
}
```

**Comment on `model`.** This key takes precedence over the admin setting. With it in place, Claude Code CLI and IDE start on model A and ignore the default chosen in Organization settings > Models. If the intent is for engineers to follow the organization default, remove the key.

**Comment on `availableModels`.** Suppose `model` is removed and the list stays as written. The list doesn't contain the organization's default model, so the Claude CLI would bypass `availableModels` and start on the selected default model anyway. That bypass happens unless `enforceAvailableModels` is set, and this file doesn't set it.

**Comment on reach.** The change description says the file covers all of our Claude Code usage, which overstates it. A `managed-settings.json` file applies only to sessions that run on the device that has the file. Local Cowork tasks on that device are included. Sessions that run anywhere else are unaffected.

**Requested change.** Drop `model` from the file. Anthropic recommends setting the default in Organization settings > Models alone, for consistent behavior across all Claude Code surfaces. Members need Claude Code CLI 2.1.199 or later to pick up that organization default.